Claude 3.7 Sonnet was named in Anthropic's April 2, 2025 announcement that Claude was authorized for FedRAMP High and DoD Impact Level 2 (IL2) workloads on Google Cloud's Vertex AI. Anthropic called it "our most intelligent model to date" at that time. The announcement said federal agencies could access the complete Claude model family, with Claude 3.7 Sonnet included. FedRAMP is the Federal Risk and Authorization Management Program.